**Q: How do I get VideoDB working in my project after adding the plugin?**

Use the `/setup` command that comes with the VideoDB plugin in the Claude marketplace. It sets up VideoDB in the current project and covers three pieces: the SDK, the API key and the hosted MCP server. Once those are in place, the command verifies the connection. Verification is therefore part of `/setup` itself and comes as its last step. It is one of the plugin's seven commands, alongside `/clip`, `/find`, `/shorts`, `/subtitles`, `/summarize` and `/transcript`.